`claude-opus-5-5`, `claude-sonnet-5-5` and `claude-haiku-5-5` are Active Claude models, fully supported and recommended, each with its own tentative retirement date. They retire not sooner than September 22, 2027, September 28, 2027 and October 7, 2027, respectively. `claude-fable-5-1` and `claude-mythos-5-1` are Active too and share an earlier date, not sooner than September 1, 2027. The dates hold on Anthropic-operated platforms, including the Claude API. Partner-operated platforms such as Amazon Bedrock decide their own.